Every Monday, the coordinator of a residential development in Kraków has to tell her director how the site's UpHome project fared. She wants a ready way to get that weekly picture from Claude without composing a long request each time.

The UpHome Control plugin for Claude includes a command for this purpose:

```
/project-health
```

The command produces a weekly health report for one UpHome project. Its scope is a single project, which matches her situation, since she is responsible for one. The plugin it belongs to is read-only and lets users ask about the buildings, apartments and controllers they manage in UpHome Admin. It is for UpHome customers in the European Union, and she can add it from its Claude marketplace listing with "Add to Claude".